`workflows = { disabled = {} }` is the explicit form that shuts off workflows for a Claude Managed Agents agent in the Anthropic Terraform provider. The same inner `disabled = {}` works for `subagents` and `advisor`. All three live in the `multiagent_20261001` object of the `multiagent` argument on the beta `anthropic_beta_agent` resource. Omission is not equivalent: when one of them is taken out of the configuration, the agent retains its current value.

```hcl
multiagent = { multiagent_20261001 = { workflows = { disabled = {} } } }
```